A long working session on a spreadsheet risks running out of context. To prevent that, Claude for Excel, the Excel add-in for Pro, Max, Team, and Enterprise plans, takes a conversation that has grown long and compacts it into a new conversation automatically. The name of this session management behavior is auto-compaction.